**Resuming a stopped scan in the Claude Security plugin**

The Claude Security plugin for Claude Code, published in the GitHub repository anthropics/claude-plugins-official, puts a team of agents to work on a codebase as security researchers. A scan runs as a `Workflow` call inside the user's Claude Code session, and that call can stop before it finishes. The plugin's claude-security skill handles this case with a job recipe named `continue-scan.md`, which the user starts by typing `/claude-security continue the scan`.

The recipe tells Claude to ask no question, to make no new report directory, and to write a report only where the recipe itself calls for one. A resumed call that fails or is stopped counts as a new stop.

Two things must exist before anything resumes. The first is a record in the current conversation of the scan's last `Workflow` call: its `args` and its Run ID, both visible whole, either at the call or in the notice of its stop. Without them, Claude says that it cannot see the scan here, that only the session that ran the scan can continue it, and that `claude --resume` reopens a closed session, and then it stops. The second is the file `scan-meta.json` in the call's run directory, `runDir`. If that file is gone, Claude says that nothing is left to continue.

Once the checks pass, Claude rereads the recipe of the original scan, which is `scan-codebase.md` when the call's `mode` is `scan` and `scan-changes.md` otherwise. A result that has already arrived needs no new call, so Claude picks up at that recipe's `save_result.py` step. Otherwise Claude repeats the call with the same `name` and `args` and adds `resumeFromRunId: "<its Run ID>"`. When the stop notice said that safeguards stopped an agent, Claude makes no call and follows the ending titled "No way on".